Which saving comes first? A solo developer selling a plugin that patches bugs in accounting scripts has one free weekend, uses both Claude Opus 5.5 and Claude Sonnet 5.5 at default effort, and pays full input price for the same growing history on every turn.

Prompt caching is the place to start: the repeated earlier part of the prompt is billed as a cache read, and quality is untouched. Anthropic re-priced recorded token counts on a 478-problem SWE-bench Pro subset to show what skipping it costs. At its default effort, `medium`, Claude Opus 5.5 would cost 3.3 times as much uncached. Claude Sonnet 5.5 at its default, `high`, would cost 3.1 times as much, with cache reads at $0.10 USD per million tokens.

Both multipliers belong to those effort levels and that benchmark, so the developer should turn caching on and then measure the plugin's own ratio.